**Can extension data be trusted once an MCP extension is Stable?**

Maturity does not change how incoming data should be handled. Whether an extension is an Experimental prototype, a Beta design or a released Stable one, whatever extension data arrives from the other peer SHOULD be regarded as untrusted by the implementer. SEP-2133 requires this handling, and the Model Context Protocol's Extension Lifecycle process, SEP-3392 (created 2026-09-25), restates it for every stage.